Priya administers her company's Claude API organization and wants to rename one of its registered encryption keys. Her worry is that she will have to resend every setting on the record and might wipe one by accident.

The Claude API's Update External Key endpoint removes that concern. It is `POST /v1/organizations/external_keys/{external_key_id}`, and it performs a partial update of an external key config: whatever she leaves out of the JSON body stays as it was. To change only the label, she sends only `display_name`:

```bash
curl https://api.anthropic.com/v1/organizations/external_keys/$EXTERNAL_KEY_ID \
    -H 'Content-Type: application/json' \
    -H 'anthropic-version: 2026-10-21' \
    -H "Authorization: Bearer $ANTHROPIC_API_KEY" \
    -d '{"display_name": "prod-us-key"}'
```

Because `geo` and `provider_config` are absent from this request, the config keeps its existing values for both.